**`developer`, `user`, and resources that predate single sign-on**

`developer` and `user` callers on a self-hosted Claude Managed Agents server can't see anything created with the server API key before single sign-on was turned on. Such a resource is handled like any other that someone else created: lists omit it, and a request for its ID gets the answer that an unknown ID would get. Sharing isn't available to these roles either, so a caller can't open a resource to another caller or to a group.